**Torn between Zoom's Meeting SDK and Video SDK. A colleague told me it comes down to what experience I want users to have. Is she right?**

She is, according to the Zoom plugin for Claude in Anthropic's knowledge-work-plugins repository. The preflight runbook for its `general` skill has a fast decision tree, and the first branch reads: "Unsure between Meeting SDK and Video SDK -> route by UX model (Zoom meeting UI vs fully custom session)." UX model here means the kind of user experience the app presents. The question to answer is whether your app should use the Zoom meeting UI or run a fully custom session, and that answer decides which SDK you are routed to.